`claude_project_ids[]` is the project filter of the Usage and Cost Analytics API, part of the beta with the header `analytics-usage-cost-2026-08-24`. A report that carries it covers only the projects it names:

```
claude_project_ids[]=claude_proj_...
```

The `claude_project_id` field of a report row is one place to get an ID. An upgraded project needs special handling: the filter must have a separate entry for each of that project's IDs.